Finishing a server tool turn that the Claude API interrupted depends on carrying state forward. Claude's partial content goes back untouched in the `assistant` role, the tool definitions stay identical, and a `container` ID is returned whenever the response supplied one. The new response may be interrupted as well, so the check repeats under a limit on continuations, like any retry loop. These steps are the handling for the `pause_turn` stop reason; with the Resumable Messages beta enabled, a resumption token is used for the continuation.